Enterprises served by HCLTech receive IT support, code remediation, and digital employee services through a platform that the company uses to run its clients' IT services. That platform is called AI Force. It was one of the three places where HCLTech was adding Claude under the partnership that Anthropic announced on October 21, 2026.